`statuses[]` is repeated once for each status you want when listing the session threads of a Claude Managed Agents (beta) session. Two statuses therefore take two occurrences of the parameter:

```
?statuses[]=running&statuses[]=idle
```

That request returns running threads and idle threads and nothing else. The parameter is optional, and a request without it returns threads of every status.